A startup founder opens the monthly bill and finds that two AI agents, one writing and one critiquing, have gone back and forth many times on each document over tiny details. Anthropic's article "Common workflow patterns for AI agents—and when to use them" (March 5, 2026) warns about exactly this in evaluator-optimizer workflows, where a generator refines content based on an evaluator's feedback. Its advice is to set clear stopping criteria before starting to iterate, by defining maximum iteration counts and specific quality thresholds. Without these guardrails, Anthropic says, the loop can become expensive: the evaluator keeps finding minor issues and the generator keeps tweaking, while quality plateaus well before the iteration stops. The founder's fix is to cap the number of rounds and define what score or standard counts as good enough.